**`execution_identity.aws_role.role_arn`**

`role_arn` is an optional string inside `execution_identity.aws_role` on the `anthropic_beta_agent` resource of the Anthropic Terraform provider. It holds the ARN of an IAM role and accepts at most 2048 characters. Its parent attribute, `execution_identity`, sets the execution principal for runs of the Managed Agents agent. The provider's documentation gives "arn:aws:iam::123456789012:role/my-agent-runner" as a sample value.

```terraform
execution_identity = {
  aws_role = {
    role_arn = "arn:aws:iam::123456789012:role/my-agent-runner"
  }
}
```